**I only need Claude to follow some odd formatting rules once, for a single report. Is building an Agent Skill overkill?**

For a single report, a prompt is the better fit. A prompt is a conversation-level instruction, and it suits one-off tasks like this one. An Agent Skill, a reusable filesystem-based package of instructions and optional resources, pays off in the opposite situation: you create it once, and it loads on demand afterward.

The signal to switch is repetition. If that report becomes a recurring job and you find yourself typing the same formatting rules into each new conversation, move them into a Skill. Because the Skill loads when needed, the guidance no longer has to be repeated from one conversation to the next.